**Q: I'm playing with the email-agent demo in claude-agent-sdk-demos, and I assumed its listeners were just a way to pop up alerts. Is there more I can do with them?**

Alerts are only one use. Listeners, the event-driven TypeScript scripts in Anthropic's email-agent demo, are meant for five kinds of work:

- Proactively monitoring for important emails, such as urgent messages from your boss.
- Responding automatically to events, for example by archiving newsletters or sending notifications.
- Building custom workflows that are triggered by email patterns.
- Running scheduled or time-based actions, such as a daily summary.
- Applying complex conditional logic to email handling.

So a listener can change your mailbox as well as tell you about it, and it can run on a schedule rather than only in response to a message.